**Transaction-mode PgBouncer needs a connection change first**

PgBouncer, a database connection pooler, puts sessions at risk when it runs in transaction mode in front of self-hosted Claude Managed Agents 0.20.0: they can end permanently. Azure's built-in PgBouncer counts as well. A deployment with this setup has to change how its servers connect to the database, and it has to do so before upgrading to 0.20.0.